**How single-cell-rna-qc hands results to the user**

The single-cell-rna-qc skill, part of the Bio-Research plugin in Anthropic's anthropics/knowledge-work-plugins repository, includes an instruction about delivering quality control results. If Claude copies outputs such as plots and `.h5ad` datasets for user access, it should copy individual files, not the entire directory. The stated reason is that users can then preview the files directly.